**Using a gcloud token to request Claude cost data**

The command `gcloud auth application-default print-access-token` prints an access token, and on Google Cloud (Anthropic managed) that token goes into the `Authorization: Bearer` header of a cost request. The variable `ANTHROPIC_GOOGLE_CLOUD_PROJECT` supplies the project in the URL, and `starting_at` sets the inclusive start of the range. Combined with the version and beta headers, these pieces form the Google Cloud call to Get Cost By Dimension, which is in beta:

```bash
curl -G https://claude.googleapis.com/v1/projects/$ANTHROPIC_GOOGLE_CLOUD_PROJECT/locations/global/claudeOrganization/invoke/v1/organizations/analytics/cost \
    -H 'anthropic-version: 2026-10-21' \
    -H 'anthropic-beta: analytics-usage-cost-2026-08-24' \
    -H "Authorization: Bearer $(gcloud auth application-default print-access-token)" \
    -d 'starting_at=2026-09-01T00:00:00Z'
```